An engineering manager notices that the MCP SDK her team depends on has not shipped its pre-release build on time. She guesses that either the whole Model Context Protocol specification release will slip or the SDK will be demoted.

SEP-3398, the MCP process proposal accepted 2026-10-14, rules out the first and makes the second non-automatic. When an SDK misses its beta or stable milestone, the miss is escalated to the Core Maintainers and the SDK Working Group, and it is disclosed in the release guidance. One SDK running late does not postpone publication of the specification. It also does not by itself change the SDK's tier, because tier decisions stay under the existing SDK tiering policy. She should plan for the specification to appear on schedule and read the release guidance for the disclosed delay.